**`"anthropic"` and `"custom"` skill entries**

The `type` value of a skill entry in Claude Managed Agents (beta) says which of two kinds of skill it points to. With `"anthropic"`, the entry refers to a pre-built Anthropic skill, and `skill_id` holds a plain name such as `xlsx`. With `"custom"`, it refers to a skill your organization created through the Skills API, and `skill_id` holds the ID from that API. Both kinds accept an optional `version`, which defaults to `"latest"`. In the Python SDK:

```python
agent = client.beta.agents.create(
    name="Financial Agent",
    model="claude-opus-5-6",
    system="You are a financial analysis agent.",
    skills=[
        {"type": "anthropic", "skill_id": "xlsx"},
        {"type": "custom", "skill_id": "skill_abc123", "version": "latest"},
    ]
)
```